Building on AppTweak's API and analyzing AppTweak data interactively are served by two separate AI plugins from AppTweak. Developers doing the first are the audience for the AppTweak API plugin, while interactive analysis belongs to the AppTweak plugin. An explanation of both, and of when each applies, ships with the AppTweak API plugin for Claude in a component called apptweak-api-guidance.